Triage of a merge-queue problem doesn't have to run every check to the end: once the timeline of recent changes explains the symptom, the investigation stops. Until then, the order is depth versus throughput, then the state of the head PR (the pull request first in line), then the timeline, then a test for a merge wave. This sequence and its stop condition come from `skills/triage/references/merge-queue.md`, the fictional worked example in Anthropic's On-Call Kit repository, anthropics/oncall-kit.